An office automation product has a settings screen where admins choose which kinds of documents Claude can produce. The developer typed the options in by hand from memory and would rather ask the platform what is on offer.

Those options are Agent Skills: packages of task-specific instructions and files that Claude loads when relevant, such as Anthropic's pre-built `pptx`, `xlsx`, `pdf` and `docx` skills. The Claude API lists the available skills at one endpoint, which needs no beta header:

```
GET /v1/skills
```

The settings screen can draw on that listing in place of the hand-typed list. To use a chosen skill on the Messages API, the app names it in the `container` parameter, for example `{"skills": [{"type": "anthropic", "skill_id": "docx", "version": "latest"}]}`, and includes the `code_execution_20260521` tool on the same request.